**Q: I found a `group_member_removal_failed` event in our Claude activity feed. The removal failed, so everyone is still in the group and I can ignore it, right?**

Not necessarily. In the Claude Compliance API's activity feed (`GET /v1/compliance/activities`), `group_member_removal_failed` means that a request to remove members from a group failed, but some of the requested members may have been removed before the failure happened. The operation may therefore have been partly applied. Check who is actually in the group before you conclude that nothing changed. The matching type for additions, `group_member_addition_failed`, carries the same warning: some requested members may have been added before the request failed.

```
GET /v1/compliance/activities?activity_types[]=group_member_removal_failed
```